**`scan_unavailable` in the Plugins API**

`scan_unavailable` is a `reason` value that can accompany `status` `errored` in a plugin version's `content_scan`, the content scanning result in the Claude Enterprise Plugins API. While scanning is on and a version is in this state, the response does not tell you whether the plugin is withheld from members. Asking to make that version the served one checks the scan again, and the new result determines the reply. You get `503` when the result remains unavailable and `400 scan_failed` when the scan could not run.